**Pre-restart checklist: email settings for self-hosted Claude Managed Agents on Kubernetes**

Run through these items before you restart a self-hosted Claude Managed Agents server with new email settings. The settings let risk detection send alerts about high-risk sessions and paused agents, and they need a release that includes risk detection. On Kubernetes they sit under `config` in the existing `server` block:

```yaml
server:
  config:
    mail:
      host: smtp.example.com
      from: cma-server@example.com
      recipients:
        - alerts@example.com
        - oncall@example.com
    console:
      url: https://cma.example.com
```

1. **All three required keys are present.** Look for `mail.host`, `mail.from` and `mail.recipients`. They have no defaults, and as soon as any `mail` setting besides the password is set, a missing one keeps the server from starting.
2. **No password appears in the file.** Kubernetes follows the same rule as Docker Compose: everything goes in the settings file except `mail.password`, which can come only from the environment. If the SMTP server needs sign-in, add `username` under `mail` and store `CMA_MAIL__PASSWORD` in the `cma-server-keys` Secret, or in the Secret named by `server.secretName` if that value is set.
3. **Recipients are bare addresses.** Each entry in `mail.recipients` (`CMA_MAIL__RECIPIENTS`) must have no display name. Every listed address gets every alert, and each recipient sees the others.
4. **The alerts have somewhere to link.** `console.url` (`CMA_CONSOLE__URL`) is the address where people open the console on the server. Nothing fills it in by default, and without it the emails arrive with no link.
5. **The console address is well formed.** It uses `https` and has no path. `http` is accepted only for `localhost` or a loopback address.
6. **There is one `server` block.** Helm keeps only the last of two blocks with the same name and shows no error.

A restart fails a check that is running.